**Seeing what a task update changed**

To learn which fields of a task were modified, code using the TypeScript Agent SDK reads the `updatedFields` string array. A status transition appears as `from` and `to` in the optional `statusChange` object. Both belong to `TaskUpdateOutput`, the result of the `TaskUpdate` tool, alongside the boolean `success`, the `taskId` and an optional `error`. Since Claude Code v2.1.268 (SDK v0.3.268), this tool requires opting in unless the model is Claude Opus 4.7, Claude Sonnet 4.6, Claude Haiku 4.5 or an earlier one.

```typescript
function logUpdate(output: TaskUpdateOutput) {
  console.log(output.taskId, output.updatedFields);
  if (output.statusChange) {
    console.log(output.statusChange.from, "->", output.statusChange.to);
  }
}
```